**`error.details.error_code`: where it appears and where it doesn't**

This field names the reason for many `400` and `403` errors in the Claude Admin API's project tags beta, within the standard error shape:

```json
{
  "type": "error",
  "error": {
    "type": "invalid_request_error",
    "message": "tags: every key must name a tag key defined in claude.ai's settings",
    "details": {
      "error_code": "unknown_tag_key"
    }
  },
  "request_id": "req_018EeWyXxfu5pfWkrYcMdjWG"
}
```

It isn't always there. Most other errors, `404` errors included, have no `details` object, and some `400` and `403` errors arrive without a code too.